Asking for an approval, following its progress and leaving a comment for teammates can all be done from a Claude conversation when a team manages its social media content in Ordinal. The Ordinal connector in the Claude marketplace provides these abilities, and its tools include `ordinal_manage_approvals`, `ordinal_list_approvals` and `ordinal_manage_comments`. Ordinal is a LinkedIn-first platform for B2B teams.